**How to onboard a Code-with-Claude Makers Cardputer**

This procedure is for someone holding a Code-with-Claude Makers Cardputer, which is an M5Stack Cardputer-Adv device. The tool for the job is CWC Makers, a plugin found in the Claude marketplace that reduces onboarding to one command.

1. Get the CWC Makers plugin from its Claude marketplace listing at claude.com/marketplace/plugins/cwc-makers.
2. Plug in the M5Stack Cardputer-Adv. The plugin's listing describes the setup as targeting a freshly plugged-in device.
3. Run the plugin's setup command:

```
/maker-setup
```

The listing names three actions that `/maker-setup` carries out, each with its own object:

| Action | What it acts on |
|---|---|
| Clones | the build-with-claude repo |
| Flashes | UIFlow firmware |
| Installs | the Claude Buddy app bundle |

Cloning copies a code repository, and here the repository is build-with-claude. Flashing writes firmware, the low-level software that runs a device, and here the firmware is UIFlow. The app bundle that gets installed on the Cardputer-Adv is called Claude Buddy.

Because the three actions are grouped under `/maker-setup`, the person setting up the Cardputer types one command instead of performing the clone, the firmware flash and the app installation as separate steps.